While browsing her project's folder under `~/.claude/projects/`, a data engineer named Mei spots files with "orphaned" and "superseded" in their names. Neither shows up when she lists past conversations to resume, and she suspects corruption.

These are earlier transcripts that Claude Code put to one side. Rather than overwrite or delete a session's previous transcript, it preserved it under one of two names in `~/.claude/projects/<project>/`:

```
<session>.orphaned-<timestamp>-<suffix>.jsonl
<session>.jsonl.superseded-<timestamp>
```

Their absence from the list is expected, since the session picker leaves these files out. Mei can still open them directly, because Claude Code's session data is plaintext. They are temporary, though. The automatic sweep removes them once they are older than the `cleanupPeriodDays` setting, 30 days by default, so anything she needs from them should be copied out before then.